Tidying a transcript between tool calls has two costs on the Claude API when the tidying removes last turn's reminder. The prompt cache stops matching at the spot where the reminder used to be, so everything after it is processed uncached. Later thinking blocks are also invalidated on nine models: Claude Haiku 5.5, Claude Mythos 5.1 and 5.2, Claude Fable 5.1 and 5.2, Claude Sonnet 5.5 and 5.6, and Claude Opus 5.5 and 5.6. Such a deletion counts as a history edit, and per-turn reminders should never be handled that way.